**I assumed only MCP clients start tasks and the server hands back an ID. Is that how SEP-1686 works?**

Both assumptions are off for SEP-1686, the Model Context Protocol tasks proposal created 2025-10-20. It uses the word requestor for whichever party augments a request with a task, and that party may be a client or a server, depending on which direction the request travels. The ID also comes from the requestor: it generates the task ID that uniquely identifies the task and includes it in the request, so the receiver does not issue one. This describes the design as accepted for the experimental feature in the `2025-11-25` specification, and later protocol changes are not reflected in the proposal.